`runtimeClass` is the key in `cma-values.yaml`, the sandbox values file of self-hosted Claude Managed Agents on Kubernetes, that names the RuntimeClass for the sandbox chart. To use the class for `runc`, the standard container runtime, add these values:

```yaml
runtimeClass:
  name: runc
  create: false
```

`name: runc` identifies the class. On Amazon EKS, `create: false` prevents the chart from creating its own class.